**Building, testing and launching Poptin emails in Claude**

Taking a Poptin email campaign from creation to launch involves editing and designing it, checking launch readiness, sending an approved test, and then sending or scheduling it once confirmation is given. Campaigns that already exist also need managing. The Poptin plugin for Claude ("Email Marketing & Pop Ups - Poptin") assigns these tasks, though not popup design, to its skill `manage-poptin-email-campaigns`.